The LLM judge, a second model that decides whether an answer is right, fits eval answers where two different sentences can both be correct. It is quick, flexible and scalable. Claude Academy's Introduction to Evals course attaches a condition to using one: grade a sample of answers by hand before you trust the judge, much as a teacher grades a few essays before leaving the rest to a teaching assistant.